A practice manager at a physiotherapy clinic, Hannah, wants to paste patient visit notes into the Claude desktop app to tidy up the wording. Her app runs as Claude Desktop on 3P (Claude Desktop with a third-party inference provider), connected to Claude Platform on AWS, and she has heard that HIPAA readiness is switched on.

She should not paste those notes. Anthropic's BAA (Business Associate Agreement) does not cover Claude Desktop on Claude Platform on AWS, and enabling HIPAA readiness does not change that. The same gap applies to Claude Models on Google Cloud (Anthropic managed), so moving to that provider would not help either.

PHI (protected health information) has to stay out of every session that uses either of these two providers.